Kwabena manages software for a chain of hotels and is automating upkeep of the add-on catalogs in its Claude organization. His plan has five steps: see all catalogs, open one, change one, add one and drop one.

Three of those steps map to beta methods on `client.beta.organization.plugin_marketplaces` in the Anthropic Python SDK. `list(**params)` calls GET /v1/organizations/plugin_marketplaces and returns `SyncPageCursor[BetaPluginMarketplace]`. `retrieve(marketplace_id, **params)` sends GET and `update(marketplace_id, **params)` sends POST to /v1/organizations/plugin_marketplaces/{marketplace_id}, and each returns a `BetaPluginMarketplace`. The Python SDK offers no create or delete method for plugin marketplaces, which leaves his last two steps without an SDK call. In the code, `client` is the SDK client and the dictionaries hold keyword parameters.

```python
marketplaces = client.beta.organization.plugin_marketplaces
page = marketplaces.list(**list_params)
one = marketplaces.retrieve(marketplace_id, **retrieve_params)
one = marketplaces.update(marketplace_id, **update_params)
```